One distinctive typeface, treated as an app's primary voice, is the starting point Claude is told to design from in the frontend prompt guide that came with Anthropic's AWS re:Invent 2025 demo. Google Fonts is the specified way to load the fonts. Both directions belong to the XML-tagged prompt block `<use_interesting_fonts>`, inside `prompts/FRONTEND_AESTHETICS_GUIDE.md` in the archived GitHub repository `anthropics/riv2025-long-horizon-coding-agent-demo`.